Dev is writing an onboarding note for new account managers at a software reseller. He wants to list, by exact name, what the team's document-signing add-on for Claude brings with it.

The PandaDoc plugin in the Claude marketplace lists seven included skills, each aimed at one job:

- `pandadoc-contract-register` builds a register of signed contracts with key terms.
- `pandadoc-documentation` answers PandaDoc product and developer questions.
- `pandadoc-engagement-tracker` tracks signing progress per recipient.
- `pandadoc-followup-list` ranks unsigned documents and drafts follow-up messages.
- `pandadoc-html-design` designs a document or template as HTML.
- `pandadoc-renewal-radar` digests contracts nearing renewal or expiry.
- `pandadoc-signing-velocity` builds a signing pipeline report.

All seven names begin with `pandadoc-`, and they appear under "What's included" on the plugin's page at claude.com/marketplace/plugins/pandadoc.